# Worked example: reading a connector's tool policies

An administrator of a Claude Enterprise organization calls List Connectors (`GET /v1/organizations/connectors`, part of the beta Connectors API, with the header `anthropic-beta: ce-connectors-2026-09-16`). A Connector is a remote MCP server added for members. One result contains these fields, with illustrative tool names:

```json
{
  "enabled": true,
  "tool_policies": [
    {"tool_name": "*", "max_permission": "ask"},
    {"tool_name": "delete_item", "max_permission": "blocked"},
    {"tool_name": "search_items", "max_permission": "allow"}
  ],
  "updated_by": null
}
```

**What the entries mean.** Each `max_permission` is a ceiling: the most that the owner lets members allow for the tool. With `allow`, Claude calls the tool without asking. With `ask`, the member approves each call. With `blocked`, the tool cannot be used. The `*` entry is the connector-wide default and is listed first; the remaining entries follow by `tool_name`, one per name. A tool without an entry is unrestricted.

**Why `enabled` is true.** The `enabled` field is the owner's on/off switch. It is false exactly when the `*` entry is `blocked`. Here `*` is `ask`, and blocking `delete_item` alone does not switch the connector off.

**Why `updated_by` can be null.** That field names who last changed the connector's own settings, as a `user_actor` (a member) or an `api_actor` (an Admin API key). It stays null until someone has made such a change, and it is also null when Anthropic made the latest one. The companion timestamp `updated_at` moves when the name, URL or other settings change, but setting a tool restriction alone leaves it as it was.

**Finding disabled connectors.** The boolean query parameter `enabled` filters on the switch, so `?enabled=false` returns only connectors whose `*` entry is `blocked`.